**Ed25519 keys for MCP Registry DNS authentication**

The Ed25519 codepath creates the key pair and TXT record for DNS authentication to the official Model Context Protocol (MCP) Registry, currently in preview. The first `openssl` command writes the key pair to `key.pem`, and the second extracts the base64 public key for the record:

```bash
MY_DOMAIN="example.com"
openssl genpkey -algorithm Ed25519 -out key.pem
PUBLIC_KEY="$(openssl pkey -in key.pem -pubout -outform DER | tail -c 32 | base64)"
echo "${MY_DOMAIN}. IN TXT \"v=MCPv1; k=ed25519; p=${PUBLIC_KEY}\""
```

OpenSSL 3.0 or later is required. The LibreSSL `openssl` binary that macOS ships by default fails with `Algorithm Ed25519 not found`.